**Briefing: finding strategic acquirers with buyer-list**

Before it names any acquirer, the buyer-list skill in the Investment Banking plugin of Anthropic's anthropics/financial-services repository studies the company for sale, called the target. This opening step covers the company's description, sector and business model; its revenue, EBITDA and growth profile; its key assets and capabilities (IP, customer relationships, geographic footprint, team); the expected valuation range; and the seller's preferences on strategic versus financial buyers, management continuity and timeline.

The second step looks for strategic acquirers in four categories, each with its own rationale for a deal.

- **Direct competitors** operate in the same space and would gain market share. The rationale is revenue synergies, eliminating a competitor and scale.
- **Adjacent players** sit in adjacent markets and could expand into the target's space. The rationale is product extension, cross-sell and new market entry.
- **Vertical integrators** are customers or suppliers that could integrate vertically. The rationale is supply chain control, margin capture and strategic lock-in.
- **Platform builders** are large companies assembling a platform in the space through M&A. The rationale is a tuck-in acquisition or filling a capability gap.

Two cautions from the skill's notes bear on this work. Direct competitors should be checked for antitrust concerns, and any that might face regulatory issues should be flagged. Recent M&A activity should be researched as well, because a fresh deal can point either way: in the skill's words, "buyers who just did a deal in the space are either hungry for more or tapped out".